The effort parameter on Claude Platform applies to all tokens in a response. That covers text and explanations, tool calls with their function arguments, and thinking whenever thinking is active. Since its reach is every output token, effort works whether a request uses thinking or not. A lower level also leads Claude to make fewer tool calls and to keep them terser.